**Pasted the Claude button HTML and got a plain link. What's missing?**

*I copied the sample for "Sign in with Claude". The logo appears, but there's no border, no padding, just ordinary link text.*

Most likely the styles aren't on the page. The sample HTML for both Claude Platform OAuth (beta) buttons, sign-in and Linked billing, depends on Anthropic's button CSS. That CSS defines the `.claude-button` rule, which matches `class="claude-button"` on the anchor and sets the fill, border, padding, and font. Put its `<style>` block in your page's `<head>`. If your Content Security Policy disallows inline styles, move the block's rules into your style sheet. The same CSS serves the "Link your Claude organization" button too.